**Headers and metadata on the fhir-developer implementation checklist**

The implementation checklist in the fhir-developer skill, part of Anthropic's Claude for Healthcare plugin, opens with four items about what a FHIR API returns. All responses set the FHIR content type. Resources include `meta.versionId` and `meta.lastUpdated`. A create returns 201 Created with a `Location` header, and an `ETag` header is built from the version id:

```
Content-Type: application/fhir+json
Location: /Patient/{id}
ETag: W/"{versionId}"
```